**Creating, viewing and removing blockchain endpoints through Claude**

To list blockchain endpoints from Claude there is a tool called `list-endpoints`, and to fetch one there is `get-endpoint`. Adding an endpoint corresponds to `create-endpoint`, while removing one corresponds to `delete-endpoint`. A separate tool, `list-chains`, is named for listing chains. All five belong to the QuickNode connector, whose Claude marketplace listing says it manages endpoints across 80+ chains and 135+ networks.